**What estate-and-tax-brief pulls from Wealth.com**

In Anthropic's Claude for Financial Advisors plugin, the estate-and-tax-brief skill uses Wealth.com as its estate platform. From Wealth.com it pulls the household's estate plan in three parts: the plan's structure, the signed status of each document, and the balance sheet. It also pulls tax material, namely the prior-year tax look-back together with that year's tax constants. These feed the meeting-ready brief that the skill prepares for the advisor.